Lucia runs operations for a museum's ticketing integration and is building a dashboard that groups failures by their negative numbers. She sees a scatter of values near -32000 and needs a way to sort them into buckets.

The Model Context Protocol (MCP), specification version 2026-07-28, gives those error codes a fixed layout:

| Codes | Meaning |
| - | - |
| `-32700`, `-32600` to `-32603` | Standard JSON-RPC 2.0 codes, used for general protocol failures |
| `-32000` to `-32019` | Legacy sub-range |
| `-32020` to `-32099` | Reserved for the MCP specification |

The last two rows together make up `-32000` to `-32099`, which JSON-RPC 2.0 reserves for implementation-defined server errors and which MCP partitions in two. Lucia makes three buckets. She leaves the legacy codes unlabelled, because apart from `-32002` receivers MUST NOT assume any specific meaning for them.